**Lab: break a working federated login on purpose**

Start from a test workload whose Anthropic SDK already uses Workload Identity Federation (WIF), swapping an identity provider's JWT for a short-lived Anthropic token. Make one change at a time, predict the symptom, then undo it.

**1. Point at a missing file.** Set `ANTHROPIC_IDENTITY_TOKEN_FILE` to a path that doesn't exist. The file-not-found error comes on the first request, because the SDK opens the file lazily at exchange time. In a deployment, verify that the projected-token volume is mounted and the path matches.

**2. Shadow the federation settings.** Export `ANTHROPIC_API_KEY`, and the SDK authenticates with the key instead. `ANTHROPIC_AUTH_TOKEN` takes precedence too. Now set the key to an empty string, which can still win its slot and fail with an empty credential. Restore the setup like this:

```bash
unset ANTHROPIC_API_KEY
```

**3. Alter the issuer.** Add a trailing slash to the registered `issuer_url`. The exchange returns `401 authentication_error`, since `iss` must equal it exactly, scheme included. Print the claim and compare byte for byte:

```bash
jq -rR 'split(".")[1] | gsub("-";"+") | gsub("_";"/") | @base64d | fromjson | .iss' <<< "$JWT"
```

**4. Send an old token.** Submit a JWT whose `exp` passed more than 30 seconds ago, beyond the skew window. Expect another `401`. The real-world check is that the provider projects fresh tokens and the SDK rereads the file.

**5. Change one letter's case.** Edit the federation rule's `subject_prefix`. The JWT still verifies but fails the rule's `match` block with a `401`, as this matcher is case-sensitive. An `audience` value with no exactly matching `aud` element fails the same way.